**A conversation about skipping the pilot**

Two engineers are using the `/claude-api build-eval` workflow on an app in which Claude reads a PDF and produces an SVG chart. A judge model will grade each output against a rubric of written criteria.

**Ines:** The rubric reads well. Can we go straight to the full run?

**Kofi:** Reading well isn't evidence. A rubric can look right and still reward the wrong thing, and the only way to find out is to watch what it does. We grade a handful of cases, say five, and put each grade beside its output.

**Ines:** Does that need a separate format?

**Kofi:** No. The pilot goes under `.claude/hillclimb/<flow>/baseline/` as `results.jsonl` rows plus `traces/<id>_rep0.json` files, just like the full run. Then we run the report builder on the flow directory and hand the owner `report.html`.

**Ines:** I could message her the five scores instead.

**Kofi:** The review happens in the report, not in a summary. She also needs the PDFs and the charts, because she can't approve grading whose raw material she hasn't read. With the full viewer we fill the `attachments` slots so they render in the Transcripts tab. With the lite report we list their paths in the handover message. Either way, that comes before we ask for sign-off.

**Ines:** And what exactly do we ask?

**Kofi:** Whether she would have scored any of the cases differently, whether something she cares about isn't being measured, and whether the grader penalizes something she doesn't actually mind.